Jonas, a mobile developer, typed "looks done, @claude review please" in a reply on one diff line of his draft pull request, and nothing happened.

For such a comment to trigger Code Review for Claude Code, four conditions must hold. It must be a top-level PR comment, not an inline comment on a diff line. "@claude review" must come at the start of the comment. The commenter must have write access to the repository. The pull request must be open and not a draft. Jonas missed three of these, so he marks the pull request ready and posts a new top-level comment:

```
@claude review
```

If a review is already running, the request is queued until the in-progress review completes. Code Review is available on Team and Enterprise plans, but not with zero data retention enabled.